To make the Claude API finish a turn that its server-side tool loop interrupted, hand the partial response back exactly as received. The content goes into the conversation under the `assistant` role as its own new message, unedited, and the next API request continues from the point of interruption. This is the handling for a response whose `stop_reason` is `"pause_turn"`. With the Python SDK, the append looks like this:

```python
if response.stop_reason == "pause_turn":
    messages.append({"role": "assistant", "content": response.content})
```